The product owner has postponed the feature, so Ravi wants Claude to quit working on its pull request and leave the branch alone.

Claude's ongoing work on a pull request is called a watch in Claude Code, and it starts after `/ship`'s review or when `/steward` is typed. To end one, Ravi types either of these commands at the prompt:

```
/ship stop
```

```
/steward stop
```

When a watch was running, it ends, and a `Stopped watching` line gives the reason `you asked`.

Ravi might see `Nothing to stop. This session isn't watching a pull request` or `No pull request is being watched in this session` instead. Either message means that no watch was running when he typed the command. He can scroll up to look for an earlier `Stopped watching` line, which gives the reason that a previous watch ended.